Elena, a research software engineer in an astronomy group, has practical questions before trying a multi-agent review on her analysis code. Will she need to guide each reviewer, will the findings point to exact places, and where can she see the reviewers listed?

The notes of the `/pr-review-toolkit:review-pr` command, in the PR Review Toolkit plugin, answer each one. They state that the agents run autonomously and return detailed reports, with each agent focusing on its specialty. Results are described as actionable, with specific file:line references, so Elena gets a file and a line to open. The notes also say that the agents use models appropriate to their complexity. According to the notes, all of the agents are available in this list:

```
/agents
```